Checkout on a florist's test storefront hangs at the delivery step, and the agent investigating can see only a frozen button. It needs what a person would look up in the browser's developer panels.

Claude's browser use tool has two diagnostic members, both disabled by default. `read_network` lists the tab's requests with method, URL, status, MIME type and timing. `read_console` lists log, warning and error lines. Enable them in the toolset entry:

```json
{
  "type": "browser_toolset_20260801",
  "configs": {
    "read_network": { "enabled": true },
    "read_console": { "enabled": true }
  }
}
```

Each returns one line per entry and covers only what accumulated in the tab since the last read. The application, which runs the browser and answers the calls, should not repeat entries that an earlier read already returned.